**Q: I figured I'd get one assistant message per reply from Claude, but my Agent SDK log shows several for what looks like a single response. Am I double-counting something?**

You aren't. The Claude Agent SDK emits one `AssistantMessage` per content block, not one per response. A content block is a single piece of Claude's output, such as text or a tool call. If Claude writes a sentence and requests two tool calls in one response, you receive three `AssistantMessage` objects, each holding one block.

To see which ones belong together, compare message IDs: all messages from the same response share one. The final text-only response, the one with no tool calls that ends the loop, also arrives as an `AssistantMessage` before the `ResultMessage`.